**Q: Moving from `computer_20241022` to `computer_20250124`. Does the tool name change, and can I drop the screen dimensions now?**

The name stays the same, and the dimensions are still required. In the Claude API beta Messages endpoint (POST `/v1/messages`), the computer use tool definition of version `computer_20250124` requires `type: "computer_20250124"`, `name: "computer"`, `display_width_px` and `display_height_px`. It also accepts `display_number`, which is optional and may be null. Among the required fields, only the `type` value differs from the `computer_20241022` definition.

```json
{
  "type": "computer_20250124",
  "name": "computer",
  "display_width_px": 1024,
  "display_height_px": 768,
  "display_number": 0
}
```

Leave out the `display_number` line if you don't want to specify one.